**Get Chat Project Usage** is the Claude API analytics endpoint at `GET /v1/organizations/analytics/apps/chat/projects`. For a given day, it returns activity metrics for each chat project in the organization. Rows are sorted by project ID, and long result sets are split into pages with cursor-based pagination. The endpoint serves organizations on a Claude Enterprise plan and needs an API key with the `read:analytics` scope.

```bash
curl https://api.anthropic.com/v1/organizations/analytics/apps/chat/projects \
    -H 'anthropic-version: 2026-10-21' \
    -H "Authorization: Bearer $ANTHROPIC_API_KEY"
```